After an acquisition, a dental-equipment supplier runs Okta for one division and Microsoft Entra ID for another. Its IT developer wants to know which directory pushed a given change into the Claude organization, and has been guessing from timestamps.

The Compliance API Activity Feed labels these events directly. A change that an identity provider (Okta, Microsoft Entra ID, and JumpCloud are examples) pushes through SCIM directory sync has an `actor.type` of `scim_directory_sync_actor`. Three fields come with it: `workos_event_id`, `directory_id`, and `idp_connection_type`. The last takes values such as `OktaSCIMV2` and `AzureSCIMV2`, which tell the two divisions' providers apart.

Because `idp_connection_type` is nullable and those values are only examples, the code should tolerate `null` or an unfamiliar string, and it can group by `directory_id` as well.